# Code review: a host-wide alert script for Claude Desktop SSH sessions

An administrator proposes this script as a Claude Code hook, a command that the Claude Code engine runs on the host of a Claude Desktop SSH remote session. `send-alert` stands for the team's own notifier. The plan is to register the script for the `Notification`, `Stop`, and `StopFailure` events for all users of a Linux host.

```bash
#!/bin/sh
send-alert "$(cat)"
echo "alert sent"
```

**Comment 1: the whole event is forwarded.** Reading standard input is right, since the engine delivers each event there as JSON and runs the script as the SSH user. But a `Stop` event carries Claude's last message too. Select only what the alert needs, such as `hook_event_name`, `session_id`, and `cwd`.

**Comment 2: the script prints, and its exit code is left implicit.** What a `Stop` hook outputs, and the code it exits with, can keep Claude's turn going. An alert script should stay silent and exit with code 0.

```bash
#!/bin/sh
msg=$(jq -c '{hook_event_name, session_id, cwd}' 2>/dev/null)
send-alert "$msg" >/dev/null 2>&1
exit 0
```

**Comment 3: the location is right, with a side effect.** Covering every user means placing the hooks in the host's Claude Code managed settings, which on Linux is `/etc/claude-code/managed-settings.json`. By default those settings take the place of the policy that Claude Desktop supplies, and a hooks-only file has the same effect. If Claude Desktop's policy should remain in force, set `parentSettingsBehavior` to `"merge"`, which layers it beneath the host's own policy.